Some HR work draws on the same documents and rules again and again: handbook questions, onboarding, a review cycle, benefits enrollment. Claude can hold those reusable files and instructions together so that each new chat on the topic makes use of them. The container for this is a Claude project, and it applies to chats that are started within it, so HR conversations belong there once it is set up.